Only platforms that Anthropic has approved for the purpose can record policy attestations on a new Claude API user profile (beta), and their request to `POST /v1/user_profiles` has to carry the `platform-efs-attestation-2026-11-05` beta header. Each attestation is filed under an attestation key that Anthropic has published, such as `efs_edc_20261119`; any other key causes a rejection. Pairing a key with `null` leaves nothing recorded for it. The parameter that carries this map is `policy_attestations`.

```
anthropic-beta: platform-efs-attestation-2026-11-05
```